Every time Aisha asks an AI coding helper for API examples for her veterinary appointment reminder service, she first types a paragraph explaining that the project is written in Python. In Claude Code she can drop that habit. The `claude-api` Agent Skill, an open-source package of Claude API and SDK reference material, works out the language by examining project files and then loads the documentation that matches.

| Example file | Language detected |
| --- | --- |
| `requirements.txt` | Python |
| `tsconfig.json` | TypeScript |
| `go.mod` | Go |

Because her repository has a `requirements.txt`, Claude gets the Python documentation automatically. Suppose she later adds a clinic dashboard with a `tsconfig.json` to the same project. The project then uses multiple languages, and Claude asks her which one applies.